**Q: I'm new to the Claude Agent SDK. I wrote a command file in `.claude/commands/`, but how do I actually fire it from Python?**

Send the slash command as the query text, and it expands into the prompt in your markdown file. Point `cwd` at the project directory:

```python
from claude_agent_sdk import ClaudeAgentOptions, ClaudeSDKClient

MODEL = "claude-opus-5-5"
messages = []

async with ClaudeSDKClient(
    options=ClaudeAgentOptions(
        model=MODEL,
        cwd="chief_of_staff_agent",
        setting_sources=["project"],
    )
) as agent:
    await agent.query("/slash-command-test this is a test")
    async for msg in agent.receive_response():
        messages.append(msg)
```

This runs `.claude/commands/slash-command-test.md` with the arguments `this is a test`. The `setting_sources` option selects which filesystem settings load. When you set it, the list must include `"project"`, or the commands in `.claude/commands/` will not load.